**Letting Claude see more than one tool at once**

A reminder assistant needs to read the current time, add durations to dates and set reminders within one conversation. Claude learns that all three tools are available when their schemas are supplied together in a single request. In the Python example from Claude Academy's Vertex AI course, that happens in `run_conversation`, where the course's `chat` function receives the schemas through its `tools` argument.

```python
response = chat(messages, tools=[
    get_current_datetime_schema,
    add_duration_to_datetime_schema,
    set_reminder_schema
])
```